A limit reset restores usage on the Claude Max plan. A subscriber who has one can use it to reset the five-hour session limit or the weekly usage limits back to full. Max otherwise refreshes its weekly allowance at a fixed time assigned to the account. The option is available only to someone who has a limit reset to use.